A real-estate assistant on the Claude API spends most of each task waiting on its own tools. A neighborhood lookup repeats with identical inputs, a third-party service occasionally hangs, and a valuation report takes a long time to generate.

Several application-side changes make slow tools faster. Caching the results of repeated lookups handles the neighborhood data. Timeouts bound the wait on the service that hangs. Where the task allows, a slow tool can also move off the critical path, the chain of steps that the answer waits on.

For the valuation report, async tools are the relevant feature. The application answers a slow custom tool's call right away, and Claude keeps working while the tool runs. The assistant can carry on with other parts of the request while the valuation is being produced.